An analyst at a regional news publisher keeps a list of recurring questions about the site's traffic numbers: where readers come from, which actions count as important, how credit is assigned to channels, and whether the data can be trusted. He wants to know whether one Claude plugin covers that range or whether he needs several. GA4 Skills by Automations.app, a plugin for Google Analytics 4 (GA4) on the Claude marketplace, says in its listing that it provides 12 advanced workflows. Automations.app names six areas for them: reporting, metrics, acquisition, key events, attribution and data quality. His questions about reader origin fall under acquisition, important actions under key events, channel credit under attribution, and trust in the figures under data quality.